**My skill works but it's clumsy in places. My understanding is that skill-creator wants me to improve it based on real use and then retest. Have I got that right?**

Yes. The skill-creator guide in the plugin-dev plugin of Anthropic's `anthropics/claude-plugins-official` repository gives a four-step iteration workflow:

1. Use the skill on real tasks.
2. Notice struggles or inefficiencies.
3. Identify how SKILL.md or the bundled resources should be updated.
4. Implement the changes and test again.

SKILL.md is the skill's required file of metadata and instructions, while bundled resources are its optional `scripts/`, `references/` and `assets/` files. An update can go into either.